**`/**/*.pem` in `sandbox.filesystem.denyRead`**

The entry `/**/*.pem` in Claude Code's `sandbox.filesystem.denyRead` list covers nothing on Linux and WSL2, so it blocks no reads by sandboxed commands. Its wildcard comes before any directory name, and on those platforms a read-list wildcard other than a trailing `/**` works only after the first directory name of the full path. The working form names a top-level directory first:

```json
{
  "sandbox": {
    "filesystem": {
      "denyRead": ["/srv/**/*.pem"]
    }
  }
}
```

Each additional top-level directory needs an entry of its own.